**The research agent's basic abilities**

Comparing model organisms for aging research requires the Python agent in the Claude Cookbook context engineering example (March 20, 2026) to find documents, read them and take notes. Locating a keyword in filenames or text, with paths and brief excerpts coming back, is done by `search_files`. Pulling in an entire document by its path is handled by `read_file`. Writing down a freeform finding, held only for that session, goes through `record_finding`. These three custom Claude API tools form the `BASE_TOOLS` list. Context management is optional: `run_research_session`, the agent loop, works whether or not such a configuration is supplied.